A Claude Tag channel manager (Enterprise plan) has four jobs in a Slack channel assigned to them: setting the default model, adding repositories, managing credentials and plugins in the channel's bundle, and editing channel instructions. Every other setting at `claude.ai/admin-settings/claude-tag` stays with Owners. On the Enterprise plan, an Owner can delegate most of those remaining settings through the **Claude Tag Admin** custom-role permission.